Small talk and trivial requests do not launch subagents in the Claude API's Python orchestration mode example, even when the mode is switched on. The example's model, `claude-opus-5-6`, is expected to handle those alone and keep parallel fan-out for substantive tasks. The instruction behind this behavior sits in the mode reminder, a system message inserted partway through the conversation. That mechanism, mid-conversation system messages, is available only on the models and platforms that support it.